**Can a Bedrock agent run in a sandbox the team hosts?**

It cannot. Amazon Bedrock has no support for Claude's self-hosted sandboxes, a beta limited to Claude Platform on AWS and the first-party Claude API. What Bedrock does carry is the beta of Managed Agents, in a reduced form: features are fewer, and the SDK client is not the one used on the other two platforms. A project needing both Managed Agents and self-hosted sandboxes therefore belongs on the Claude API or Claude Platform on AWS.